Rosa, a senior engineer at a mobile game studio, spends her afternoons chasing bugs one at a time. She would like to study how Claude can take on longer jobs such as coding work, debugging and operating a computer.

The "Agents" part of the Claude Academy course "Claude with Amazon Bedrock" gathers those subjects. Its lessons are Claude Code in action, enhancements with MCP (Model Context Protocol) servers, parallelizing Claude Code, automated debugging, Computer Use, how Computer Use works and qualities of agents.

For her bug backlog, Rosa can start with Claude Code in action and continue to the lessons on parallelizing Claude Code and automated debugging. The two Computer Use lessons address her last interest. "Agents" is the final subject area of the course, and the final assessment quiz comes after it.